Claude Max, one of Anthropic's subscription plans, includes $100 in API credit every month for the Claude Platform. A Max subscriber can spend that credit running their own apps and agents without adding a payment method. Anthropic announced this inclusion on October 7, 2026, alongside monthly credits for the Ultra and Team plans.